**Isn't Claude limited to 100 PDF pages per call, full stop?**

The 100-page figure applies only when the request's context window is under 1M tokens. Otherwise the maximum is 600 pages per request.

Two details matter when you plan around these numbers. First, the limit is on the entire request payload, so it isn't a per-file allowance: several PDFs sent together share it. Second, the page cap isn't always the limit you meet first. A dense PDF, meaning one with many small-font pages, complex tables, or heavy graphics, can fill the context window before the page count reaches the cap. Splitting such a document into sections is the thing to try.